An exact-title lookup is how a plant's Operations Command Center dashboard gets located when its link cannot be saved. If the Open work page can't be written, so the `## Dashboards` line cannot be added, Claude is instructed to look the dashboard up by exact title, give the user its URL, and disclose that the link was not saved. The skill that prescribes this is `morning-plant-pulse`, the overnight reporting skill in Anthropic's Claude for Manufacturing plugin.